`--server-card <url>` makes the MCP Inspector CLI connect to the server described by a Server Card, the JSON document listing a remote MCP server's URL, headers and protocol versions. The value is either a card URL or an MCP endpoint URL, in which case the reserved `<url>/server-card` is tried. Discovery from a domain's AI Catalog isn't offered for connecting, because choosing a catalog entry needs the web client's picker.

```bash
mcp-inspector --cli --server-card https://example.com/mcp/server-card --method tools/list
```